**`items.capabilities.thinking.types`**

In the Anthropic Terraform provider, `items.capabilities.thinking.types` is the part of the `anthropic_models` data source that breaks a model's thinking support down by type. It has four nested attributes: `adaptive`, `between_tools`, `disabled` and `enabled`. Each one corresponds to a thinking type of the same name and contains a single read-only Boolean, `supported`.

```text
items.capabilities.thinking.types.adaptive.supported
items.capabilities.thinking.types.between_tools.supported
items.capabilities.thinking.types.disabled.supported
items.capabilities.thinking.types.enabled.supported
```